**Noise and harness artifacts behind a moving score**

Noise and harness artifacts are the two likely explanations when an eval score shifts but the engagement rate stays where it was. The engagement rate measures how often the mechanism under test fired, for instance how frequently the agent called a tool. The harness is the setup that runs the eval cases. In a `/claude-api hillclimb` loop on a Claude-powered app, this mismatch is a reason to pause: determine which of the two is responsible before another change is stacked on top.